# How to deny a spend limit increase request with the Claude API

A spend limit increase request asks for a higher spending limit in an organization. While the request is pending, the Claude API's Deny Spend Limit Increase Request endpoint can turn it down.

**1. Get the request's ID.** The ID is a string that fills the path parameter `spend_limit_increase_request_id` in `POST /v1/organizations/spend_limit_increase_requests/{spend_limit_increase_request_id}/deny`.

**2. Decide whether the requester should hear about it.** Anthropic sends the requester an email about the denial unless you set `suppress_notification`. That optional boolean is the only body parameter, so the body is either `{}` or `{"suppress_notification": true}`.

**3. Send the call.** This curl command sends an empty body, so the requester is emailed:

```bash
curl https://api.anthropic.com/v1/organizations/spend_limit_increase_requests/$SPEND_LIMIT_INCREASE_REQUEST_ID/deny \
    -H 'Content-Type: application/json' \
    -H 'anthropic-version: 2026-10-21' \
    -H "Authorization: Bearer $ANTHROPIC_API_KEY" \
    -d '{}'
```

The command includes `anthropic-version`, although this endpoint treats that header as optional.

**4. Read the result.** A 200 response holds a `SpendLimitIncreaseRequest` object. Its `type` is `"spend_limit_increase_request"`, and its other fields are `id`, `actor`, `created_at`, `period`, `resolution`, `resolved_at`, `resolved_by`, `spend_summary` and `status`.

**5. Retry if the outcome is unclear.** When a connection drops before the response arrives, you can repeat the call, because the endpoint is idempotent on a request whose status is already `denied`. The exception is a request that someone has approved in the meantime: denying an `approved` request returns HTTP 400.